Yesterday a database developer got most of the way through a migration with Claude Code. Today she has meetings and wants that same conversation to finish the work unattended, without pasting a summary into a new session.

She passes the conversation's full session ID to `--resume` and adds `--bg`, which runs it as a background session with no terminal attached:

```bash
claude --resume 1f0e2c9a-6d0b-4c11-9f39-2a77c1d4e8b5 --bg "pick up where you left off and finish the migration"
```

On Claude Code v2.1.257 or later, there are two possible outcomes. The session may continue under the same ID, in which case agent view (`claude agents`, in research preview) shows one row for it. Otherwise Claude Code starts a copy under a new ID and prints a `note:` line explaining why it couldn't continue in place.